When an MCP server expects a fixed bearer token, such as a personal access token or an API key, the Anthropic Terraform provider accepts that secret through a sensitive, write-only String. Being write-only keeps it out of Terraform state and plan output, and requires Terraform 1.11 or later. The argument is `auth.static_bearer.token_wo` on the `anthropic_beta_vault_credential` resource, which stores a credential in a vault.